**Long-running work in Claude Code: before and after 2.1.271**

Several changes in Claude Code 2.1.271 affect work that runs or waits for a long time. The table compares the earlier behavior with what the release introduced.

| Area | Before 2.1.271 | In 2.1.271 |
|---|---|---|
| Monitor watches | A `persistent` option with no timeout | Always a deadline: at most 30 minutes, 10 in single-prompt `-p` runs |
| Dynamic workflows at a usage limit | Affected agents were dropped | The workflow pauses and continues automatically when the limit resets |
| Medium workflow size guideline | 15 agents | 10 agents |
| Published artifacts watched per session | Up to 5 | Up to 10 |

Monitor watches now end, but they notify Claude to re-arm. Dynamic workflows, which run multiple agents, wait out a usage limit without losing agents. On Pro plans, their default size also changed to small.

Artifact watching looks for republishes made elsewhere, and one session can now follow twice as many published artifacts at once. The same release changed how Markdown files look when published as artifacts: they render as styled document pages, with a title header, document typography and syntax-highlighted code.

The last change concerns `claude mcp serve`. A running tool call now sends a progress update every 30 seconds. Clients can therefore show that the call is still running, and idle timeouts don't abort a long command that prints nothing.